`allowed_hosts` and the per-tool domain lists differ in scope within Claude Managed Agents. The environment's `allowed_hosts` constrains `web_search` and `web_fetch` solely under `limited` networking. An `allowed_domains` or `blocked_domains` list, written on a tool's `configs` entry, applies in every environment. That includes `unrestricted` networking, which by itself sets no boundary on the web tools. This entry blocks one host no matter where the session runs:

```json
{
  "type": "web_search",
  "name": "web_search",
  "enabled": true,
  "blocked_domains": ["ads.example.com"]
}
```